**Worked example: a cross-asset question from a fixed-income desk**

Traders can ask Claude cross-asset questions in plain language, according to Anthropic's guide "The AI Investment Firm". One of the guide's own examples shows how such a request proceeds.

A trader on a fixed-income desk wants to know bond relative value under a rate shock and asks Claude for it in ordinary words. Claude's work then has three parts. It first obtains prices, which it pulls through market-data connectors. Next come the calculations, which Claude runs in code using the pricing tools. Finally, Claude writes up the result for the trader.

The same pattern serves other desks in the guide, with a different question each time. On a digital-asset desk, the question can be about funding rates and on-chain liquidity. An event-contract desk can use Claude to compare pricing across venues.

As an outcome, the guide states that traders get same-day answers to their cross-asset questions. It pairs this with a second result in trading and execution, one that concerns engineers: they can diagnose incidents faster, because agents gather evidence from logs, tick data and configuration and rank the likely causes when fills or latencies look wrong.